# How to remove a member from an organization with the Claude API

The Remove User endpoint, one of the Claude API's beta organization endpoints, takes a member out of the organization. It uses the HTTP method `DELETE` on the path `/v1/organizations/users/{user_id}`.

**Step 1: Have the member's ID ready.** The path holds a single parameter, `user_id`. It is a string, and its value is the ID of the User being removed, such as `user_01WxYzAbCdEfGhJkMnPqRsTu`. In the command below, the shell variable `USER_ID` supplies it.

**Step 2: Put your API key in the environment.** The request authenticates by sending the key as a Bearer token in the `Authorization` header. The command reads it from `ANTHROPIC_API_KEY`.

**Step 3: Send the request.**

```bash
curl https://api.anthropic.com/v1/organizations/users/$USER_ID \
    -X DELETE \
    -H 'anthropic-version: 2026-10-21' \
    -H "Authorization: Bearer $ANTHROPIC_API_KEY"
```

The `anthropic-version` header is a string and is optional on this endpoint. This request includes it with the value `2026-10-21`.

**Step 4: Check the reply.** When the removal succeeds, the status is HTTP 200 and the body is a JSON object with three fields, `id`, `type` and `user_id`:

```json
{
  "id": "user_01WxYzAbCdEfGhJkMnPqRsTu",
  "type": "user_deleted",
  "user_id": "user_01WxYzAbCdEfGhJkMnPqRsTu"
}
```

A failed call comes back with an error status and an error body in place of this object, so look at the status code before treating the member as removed.